`transcripts` in an Enterprise Frontier Safeguards (beta) Safety Case file is an array of entries describing the messages to investigate. `item_id` is the `id` of the Messages API response. `user_profile_id` is the user profile that sent the message, and Anthropic can omit the key even if you sent one. `object_key` locates the Transcript in your bucket, or is `null` if Anthropic kept no copy; the object can also be absent. The key's folder is the workspace's UUID, not its `wrkspc_` ID, or `default` if the messages name no workspace.

```json
{
  "item_id": "msg_01XFDUDYJgAACzvnptvVoYEL",
  "object_key": "transcripts/flagged/4da8b33b-8235-3151-ffb5-1e5cc2230505/MESSAGE_SOURCE_PUBLIC_API_SAMPLING_CALL-msg_01XFDUDYJgAACzvnptvVoYEL.json"
}
```